The owner of a small translation agency asks Claude for a quarterly tax estimate, but her saved business details never recorded where the company is based or what money its books are kept in. The tax-season-organizer skill in Anthropic's small-business plugin has an instruction for this gap when the ledger is Xero. In quarterly mode, if the business context has no Country or Currency, Claude is told to read `get_organisation_info` first. That tool returns both values, plus the base currency that the profit and loss (P&L) report is in. Only afterwards does Claude call `get_profit_and_loss` for January 1 through the last day of the most recently completed quarter. The skill's modes cover US federal tax, and its guide says to confirm each Xero quarterly tool name before the first live run.